# Predict the result: five memory store puzzles

Each puzzle concerns memory stores (beta) in Claude Managed Agents, for a session on the Claude API in a cloud environment. A memory store holds text documents, called memories, that persist across sessions and appear to the agent as a directory.

**1. A store is named "Garden Plans / Spring". Where is it mounted?**
At `/mnt/memory/garden-plans-spring/`. The display name is lowercased, and every run of non-alphanumeric characters collapses into one hyphen. Application code should skip this calculation and take the value of `mount_path` from the session's memory-store resource (`mountPath` in Java and PHP, `MountPath` in C# and Go).

**2. The agent writes `/mnt/memory/scratch.md`. Is the file saved?**
It isn't. That path lies outside every store's mount, and the parent directory `/mnt/memory/` is mounted read-only. A write inside a mount fails too if the store was attached with `read_only` access, because the filesystem enforces that mode.

**3. Ten minutes into the session, you want to add a second store. Can you?**
No. Unlike file resources, memory stores are named in the `resources` array (`Resources` in C# and Go) only when the session is created. A running session can neither gain nor lose one.

**4. You list memories with `path_prefix=/seeds/`. The store holds `/seeds/beans.md` and `/seeds-2/peas.md`. What returns?**
Only `/seeds/beans.md`. The prefix is compared segment by segment, and it has to end in `/`.

**5. The same list call is repeated with `depth=0`, `depth=1` and `depth=3`. What differs?**
With `0` you get the entire subtree, exactly as if `depth` were left out. With `1` you get direct children only. With `3` the request fails with a `400` error, as does any value other than `0` or `1`.